To get a link from the command line that lets a user profile's end-user enroll in a program, send a JSON body with the `enroll_end_user` action, a version header and a bearer API key. `$USER_PROFILE_ID` holds the profile's `uprof_...` ID.

```bash
curl https://api.anthropic.com/v1/user_profiles/$USER_PROFILE_ID/action_urls -H 'Content-Type: application/json' -H 'anthropic-version: 2026-10-21' -H "Authorization: Bearer $ANTHROPIC_API_KEY" -d '{"action": {"type": "enroll_end_user"}}'
```

This curl request reaches the Claude API endpoint named Create Action URL.